**The deny endpoint for spend limit increase requests (Claude Enterprise Admin API)**

`POST /v1/organizations/spend_limit_increase_requests/{spend_limit_increase_request_id}/deny` denies a member's pending request for a higher spend limit, which is the cap on their usage credit spending over a recurring period. The ID in the path carries the prefix `slir_`. A successful call returns a SpendLimitIncreaseRequest in status `denied`. The Admin API key needs the `write:spend_limits` scope. The endpoint is part of the Claude Enterprise Admin API, currently in public beta for Enterprise organizations with usage credits enabled.